**Q: Capacity planning for a gradual move from Claude Opus 5.5 to Claude Opus 5.6, both in fast mode. One rate limit budget or two?**

Plan for one. Claude Opus 5.6 and Claude Opus 5.5 share a single fast mode rate limit on platforms where both models have fast mode. During the migration, add the two models' fast mode traffic together when comparing it with the limit, since running them side by side doesn't give you a second allowance.

That shared limit is dedicated to fast mode (the premium option for higher output tokens per second) and is separate from standard rate limits. Check your platform as well: fast mode for Claude Opus 5.6 is available on Claude Models on Google Cloud (Anthropic managed) and Claude Models on Google Cloud (Google managed). On the Google managed offering, Google Cloud manages rate limits and quotas.